`response.content` in the Anthropic Python SDK holds the blocks of a Claude API response, and each block has a `type`. The Claude Cookbook guide "Summarization with Claude" warns that current models may return a leading thinking block, so the answer should not be read from `response.content[0]`. Its code keeps only blocks of type `"text"` and concatenates them:

```python
text_blocks = [block.text for block in response.content if block.type == "text"]
text = "".join(text_blocks)
```